**I unlinked someone yesterday and today they're back in my app with the same `sub`. Is this a bug in signing in with Claude?**

It's the intended behavior of this beta feature. Unlinking ends the sign-in connection, meaning the lasting link between your OAuth app and that person's Claude account. It doesn't block the user, and it doesn't change their `sub`, the value in the ID token claims that identifies them. Nothing in an unlink prevents a fresh sign-in.

Keeping them out is your app's responsibility. Record that `sub` as blocked and reject it when it shows up at sign-in. Since unlinking leaves the `sub` unchanged, the value you block is the same one they come back with.